`product_surface` is the value in Compliance API session responses that identifies which Claude product a session came from. On the local session endpoints (`/v1/compliance/apps/sessions/local`), available to Claude Enterprise organizations, these values mark products running on the user's machine:

- `cowork`: Cowork in Claude Desktop
- `claude_code`: Claude Code in the terminal, Claude Desktop, or an IDE extension
- `claude_science`: the Claude Science desktop app (beta coverage)
- `claude_in_chrome`: Claude in Chrome's classic side panel and scheduled shortcuts (beta coverage)